A message edit in a Claude Tag thread, where Claude is working on a task in Slack, reaches Claude as a note. One note arrives each time the message is edited, showing what it said before and what it says now. Both versions become part of the session's transcript. Editing therefore doesn't remove the earlier text from what Anthropic stores.